Two engineers disagree about an experiment log. Their chess-commentary generator moved from Claude Opus 5.5 to Claude Fable 5.2 on the Messages API, and neither version of the code says how hard the model should work. One engineer labelled both runs as having identical settings.

The label is wrong. Effort is the Claude Platform setting that trades cost for intelligence, and a request that leaves it unset gets the model's default. For Claude Fable 5.2 on the Messages API, that default is `high`. Claude Opus 5.5 defaults to `medium`. The switch therefore changed the effort level along with the model.

The log should record `high` for the Claude Fable 5.2 run. If the commentary is good enough and the bill is too large, the next test is a lower effort level on Claude Fable 5.2, compared on cost per completed task.